**`offline_access` consent and Conditional Access for Claude Code's browser sign-in**

`offline_access` consent and Microsoft Entra Conditional Access both need a check before Claude Code is allowed to sign in with the browser instead of the Entra broker. Grant consent for `offline_access` if the tenant requires it. Where Conditional Access policies check the device, set up developers' browsers to identify the device, for example Microsoft Edge signed in with the work account on an Entra-joined Windows device. A browser can't meet a policy that requires token protection.